An engineering firm runs simulations that take twenty minutes each, started by Claude through async tools, the Claude Messages API feature for slow background calls. A several-minute network outage ended the loop, and a nearly finished simulation was stopped with it.

The firm's code follows Anthropic's async tool loop tutorial, whose Python client is created like this:

```python
client = anthropic.Anthropic(max_retries=10)
```

The SDK default is 2 retries. Ten retries usually take under a minute, or longer if the API says how long to wait. When the last one fails, or the error is one the SDK doesn't retry, the loop ends and the cleanup code stops the running work.

Work that must survive a longer interruption needs retry logic in the application. Catch overload and connection errors, then send the request again while calls are running, with a delay between attempts and a limit on them.